**Limiting how many helpers run at once**

Yuki audits a very large codebase from a modest laptop. She worries that one request like "check every module" could make Claude Code start more background helpers than she wants, so she has been splitting such requests into small batches by hand.

Claude Code 2.1.217 (July 21, 2026) added a cap on concurrently running subagents, the helper agents that Claude launches, so that one message can't fan out unbounded background agents. The default is 20. The variable `CLAUDE_CODE_MAX_CONCURRENT_SUBAGENTS` overrides it, and Yuki could choose a smaller number:

```bash
CLAUDE_CODE_MAX_CONCURRENT_SUBAGENTS=5 claude
```

The cap counts subagents that are running at the same time, which is the quantity she was trying to hold down with her batches.